A creative work can facilitate a relationship, and that relationship counts as a kind of value separate from the experience the work produces or the qualities that set it apart from other works. Claude Academy's AI Fluency for Creative Work course calls it Human Connection (Connection) and places it among the three dimensions of its Creative Value Lens, a tool for analyzing the value of creative work.